`anthropic-version` is an optional string header on the Claude API's Delete RBAC Group endpoint, the beta endpoint that lets Claude Enterprise organizations delete an RBAC Group. The example request in the Claude API reference sends it with the value `2026-10-21`:

```bash
curl https://api.anthropic.com/v1/organizations/rbac_groups/$RBAC_GROUP_ID \
    -X DELETE \
    -H 'anthropic-version: 2026-10-21' \
    -H "Authorization: Bearer $ANTHROPIC_API_KEY"
```